`operator-guide.md` describes one particular version of self-hosted Claude Managed Agents, the option in which you host the Managed Agents service and its sandboxes on your own infrastructure. Every release comes as an archive, and the file inside a given archive is the operator guide for that release. You install each release yourself, so the guide that matches your server is the one in the archive of the version you run.